**I gave Claude the company name and asked for an earnings update. What else is worth telling it?**

Add context. When you work with Claude for Financial Services Skills, share relevant details such as the industry, the time period, and the specific metrics you want the analysis to focus on. These Skills are specialized tools for financial analysis, research, and document creation, in research preview for Claude for Financial Services users who get access through the waitlist.

In your case, the Earnings Analysis Skill writes update reports on quarterly results for companies already under coverage. A fuller request would say which quarter you mean, what industry the company operates in, and which metrics matter most to you. Supplying industry, period, and focus metrics is recommended for the other five Skills as well.